Before each deployment, a release manager named Kofi writes down exactly which version of every skill a "newest" reference points to at that moment. He also wants to know whether his script must handle a skill that has no version at all.

The `anthropic_beta_skills` data source in the Anthropic Terraform provider (`anthropics/anthropic`, public beta) gives him `latest_version_id` on each item. This read-only string is the ID of the newest Skill Version, and it is what `latest` references resolve to. It is always set, because a Skill holds at least one version, so the empty case Kofi feared does not arise.

```hcl
data "anthropic_beta_skills" "all" {}

output "latest_versions" {
  value = { for s in data.anthropic_beta_skills.all.items : s.id => s.latest_version_id }
}
```

The output maps each skill's unique `id` to its newest version ID.